Progress updates, the remarks a model makes between tool calls, change location in the Messages API response on Claude Sonnet 5.6. Six models deliver them in `text` blocks: Claude Sonnet 5, Sonnet 4.6, Sonnet 4.5, Sonnet 4, Haiku 5.5 and Haiku 4.5. Sonnet 5.6 places any update that runs past a sentence or two in a `thinking` block, and such a block has no text by default. An interface that used the `between_tools` thinking type on Claude Sonnet 5.5 to show the updates also stops showing them after the move.